Two data centers serve a shipping insurer's claims tool to Claude, each trusting a different signing authority, and one of those authorities lapses next month. No slot is free for a new one.

When two clusters or Docker Compose first hosts each use one of a Claude Enterprise MCP tunnel's two certificate authorities (CAs), room is made by removing an install. Pick the install whose CA expired or expires first, remove any hosts that were added to it, and then remove the install.

When it returns depends on the remaining CA:

- If the other CA needs no replacement, add the install again and stop there.
- Otherwise, add it only after the replacement procedure's last step, since a new CA would occupy the room that the procedure needs.

Adding it back means adding the cluster or adding each host, and a revoked CA must not be reused.